A sales manager, Oluwaseun, wants a screen that shows the mood of a Zoom call and any promised follow-ups while the call is still running. His developer needs a shape for the code.

The real-time AI processing pattern in the Zoom plugin's AI Companion Integration guide (anthropics/knowledge-work-plugins) provides one. It relies on RTMS, the SDK the guide uses for live transcript streaming, which requires Zoom's approval. On each `transcript` event, the handler sends `data.text` to the developer's own AI service twice, once for sentiment and once for action items, and then pushes both results to a live dashboard:

```javascript
rtmsClient.on('transcript', async (data) => {
  const sentiment = await analyzesentiment(data.text);
  const actionItems = await extractActionItems(data.text);
  
  updateDashboard({ sentiment, actionItems });
});
```

RTMS supplies the text, and the analysis happens in the AI service that Oluwaseun's developer connects.